**Do Bundle changes leave a record anywhere?**

*A few of us have scripts that touch our Claude Tag Bundles, and I was wondering whether those changes just happen silently or get logged somewhere I can look at.*

They're recorded. A change to a Bundle records events in the Activity Feed, and the Claude Tag Activity Feed events reference is where you look up which events a Bundle change produces. A Bundle, in Claude Tag, is a named set of access (connectors, repositories, plugins, credentials, domains) with optional instructions, attached to Slack channels or workspaces so that Claude can use a team's tools. The Claude Tag API that your scripts call is in beta and open to Claude Enterprise organizations only.